An automated dependency update lands in the review queue of Dana, a release manager at a logistics company. It proposes moving the Anthropic TypeScript Vertex SDK, the library her team uses to call Claude on Google Vertex, from 0.22.0 to 1.0.0. She usually merges such updates quickly and wonders whether this one deserves more care.

It does. Version 1.0.0 of the Anthropic TypeScript Vertex SDK, released on 2026-10-21, added support for the new API version 2026-10-21, and that change was flagged as breaking. The API version's name is a date that matches the day of the release. A breaking change is one that existing code may not survive untouched, so Dana takes the update out of the quick-merge pile and has the team test its Claude calls against 1.0.0 first.